**Is the computer toolset Python-only?**

*We're a TypeScript shop. I had the impression that desktop control only existed in Python and that TypeScript just got the browser part. Also, is any of it generally available yet?*

TypeScript has both. Anthropic's TypeScript SDK and Python SDK each provide the browser toolset class, for agents that work in a web browser, and the computer toolset class, for agents that work on a desktop. Your team can build either kind of agent without changing languages. On release status, neither class is generally available, because the browser toolset class and the computer toolset class are both in beta.